Authority over a plant's configuration in Claude for Manufacturing rests with two Markdown files: one for plant setup and one for plant rates. Each of them appears on its own private page as an exact, byte-for-byte copy, with a readable view next to it. Hand edits to that view are ruled out by the plugin's config-profile contract. Producing the view again is the job of a script command, `plant_setup.py render`.